**Built-in fetch tool in Claude Tag**

Claude's built-in fetch tool opens pages, and in an Anthropic-hosted Claude Tag environment those pages follow the environment's network access setting. The environment is the compute configuration a channel's sessions run in. Domain entries and connectors apply to requests that go through Agent Proxy, the component that forwards allowed requests and injects credentials, so they don't apply to pages the fetch tool opens. When the tool reports "blocked by the network egress proxy", the fix is an environment that allows the host.